First questions work fine in a live astronomy tutor, but follow-ups fail. The app streams Claude's reply to the browser and assembles the saved message from only the words that arrive. When that message goes back to the Claude API, the response is a 400 error:

```text
messages.{i}.content.{j}: Invalid `signature` in `thinking` block
```

A thinking block holds Claude's reasoning plus a signature, and the API rejects a signature that is cut short, changed, or empty. In a stream there is a `signature_delta` event that has to be kept, and the tutor's assembly code ignored it.

The SDK has a helper that builds the message from a stream and keeps the `signature_delta` event. The developer saves the message that the helper produces, whole signature included, and sends that one in the next request.